A home repair app has a library of how-to guides that mix written steps, photos, and short video clips. Search covers only the captions that an intern types for each clip, so a user looking for "resealing a window frame" misses any footage that was never captioned.

A multimodal embedding model, which turns several kinds of media into vectors, fits this library. Anthropic does not offer an embedding model itself, and its embeddings guide covers Voyage AI by MongoDB. Voyage AI's `voyage-multimodal-3.5` can vectorize interleaved text, images, and videos, and it is described as the first production-grade video embedding model.

The model has a context length of 32,000 tokens. Its vectors have 1024 dimensions by default, and 256, 512, and 2048 are also supported. In the `voyageai` Python package, the developer calls `voyage-multimodal-3.5` with `multimodal_embed()` instead of `embed()`, the method used for text embedding models.